Both the Claude CLI and Anthropic's Rust SDK ship without a tool runner. Because client-side compaction (`compaction_control`, which has Claude summarize a long conversation and swaps the history for that summary) is an option of the tool runner, neither of them can use it. Server-side compaction fills the gap in each case. Rust developers are pointed to server-side compaction at a token threshold, and CLI users get compaction handled on Anthropic's servers with no SDK-side integration.